Priya, a genomics postdoc, wants Claude to clean her sequencing data and run the analysis code. A friend at another lab does this in an ordinary Claude chat, but Priya can't get it there. Her organization has zero data retention (ZDR) for Claude Code.

The tool she wants is Claude Science, a beta that adds scientific research tools to Claude. An organization with ZDR for Claude Code can't use Claude Science in chat. Priya can use it in Cowork on her own computer instead, by starting a Cowork task in the Claude desktop app.

That route is closed if her organization also has HIPAA compliance enabled, or uses a customer-managed encryption key for only some workspaces. A key that covers the whole organization brings additional steps and limits. Priya should also know that ZDR does not cover Cowork sessions.